**Web search in self-hosted sessions on Amazon Bedrock**

Web search isn't available to a self-hosted Claude Code session that sends its model requests to Amazon Bedrock. Self-hosted environments, in public beta on Team and Enterprise plans, run cloud sessions on your own infrastructure, and a runner started with `CLAUDE_CODE_USE_BEDROCK=1` routes those sessions' model calls through your AWS account. Web search is one of the Claude Code capabilities that vary by provider.